`if event.StopReason.Type != "requires_action" { break events }` is the guarded exit of the Go stream loop for Claude Managed Agents, and it belongs to the `anthropic.BetaManagedAgentsSessionStatusIdleEvent` case. Its counterpart, the `anthropic.BetaManagedAgentsSessionStatusTerminatedEvent` case, runs `break events` with no condition. Both refer to the `events:` label on the `for stream.Next()` loop. The types come from the beta namespace of the Anthropic Go SDK.

```go
events:
for stream.Next() {
    switch event := stream.Current().AsAny().(type) {
    case anthropic.BetaManagedAgentsSessionStatusIdleEvent:
        if event.StopReason.Type != "requires_action" {
            break events
        }
    case anthropic.BetaManagedAgentsSessionStatusTerminatedEvent:
        break events
    }
}
```